# The Verification Portal and the account team for restricted models

The Verification Portal handles applications and linked cloud accounts for access programs and restricted models when an organization moves from Claude Enterprise to Claude Desktop on 3P (Claude Desktop on a third-party provider). An organization holding an access program grant links its cloud account there and turns on access. For limited-availability models and grants, the contact is the Anthropic account team.